Sign in with Claude support is built through a sequence of six steps: choose a client type, create the OAuth app in the Claude Console, set up client authentication, write the sign-in code, test, and publish. The third step applies only to confidential clients. Signing in with Claude is a Beta Service, so its endpoints, parameters, and behavior can change during the beta, and it might not be suitable for production use.